A recruiter asks Claude to go through a series of job-board pages in her browser. She stays at her desk expecting to confirm every click, and is surprised when Claude moves from step to step without asking.

This is the default behavior of the Cowork side panel in Claude in Chrome, the version of the panel that runs as a Claude Cowork session. It starts in a mode called "Automatically approve." In that mode Claude works continuously and stops only when an action needs the user's approval, so she should expect a pause at those moments and not at each step. The Cowork side panel is what Pro, Max, Ultra, and Team users get, along with Enterprise users whose admin has enabled it.